**Q: I tend to put off updates for ages. Will Claude Desktop just restart on me with no warning when it decides it has waited long enough?**

You get a short warning first. Claude Desktop v18.57950.1 (2026-12-08) added a notification that appears one minute before the app restarts itself to install an overdue update. The release listed it as a general change to the app.

One minute is a small window, so if you see that notification in the middle of something, use the time to get ready for the restart.